Casting a wide net first and narrowing it afterward is one way to improve which chunks a RAG (retrieval augmented generation) system hands to Claude. The retriever deliberately collects a surplus of candidates, such as 100 chunks, in a step called broad retrieval. A specialized model then scores them and retains just the k most relevant, a step called precise selection. The Claude Cookbook's contextual retrieval guide, dated September 13, 2024, calls this two-stage method reranking.